spec.md, the requirements and design spec in Claude Academy's AI-native SDLC playbook, is generated when a product owner opens a Claude session with the organization's policy skills available and attaches intent.md, the approved request. The prompt should point at the intent, name the constraints and demand flagged concerns. The playbook's example reads:

```
Read the attached intent.md and produce a requirements and design spec for integrating it into our existing codebase. Apply the skills available to you so the plan conforms to our brand guidelines, security policies and UX standards. Document the spec fully as spec.md, ready to hand to the engineering team. Describe clearly any areas of concern, especially where you cannot satisfy contradicting policies.
```